Mei teaches a university course on cloud automation, and a student asks her whether every tool in an agent's toolset has to be configured one by one, or whether a single baseline can cover them all.

Both levels exist in the `anthropic_beta_bedrock_agent` resource, which the Anthropic Terraform provider (public beta) uses for a Managed Agents agent on Amazon Bedrock. The block `tools.agent_toolset_20260401` takes two attributes. One is `default_config`, the default configuration applied to all tools in the set. The other is `configs`, a list of per-tool configuration overrides. The baseline therefore goes in `default_config`, and exceptions for single tools go in `configs`. Since both are optional, `agent_toolset_20260401 = {}` is a valid shape. Mei shows the student an override for one tool:

```terraform
tools = [{
  agent_toolset_20260401 = {
    configs = [{ bash = { enabled = false } }]
  }
}]
```